Priyanka's company has just rebranded, and she handles its partner listings. The firm's connector in the Claude directory still shows the old icon, a description written a year ago, and a category that no longer matches what the product does. She asks engineering whether the next server deployment can carry the new look.

These items are listing details, and for a connector they are edited in the developer portal at claude.ai/directory/manage, the same portal the connector was submitted from. The description, categories, icon, and other listing details are all changed there.

She should allow for review when planning launch day. Some changes can be made directly and others require review; the tool names shown on the listing, for example, are updated through a listing edit that a reviewer approves. The listing's URL slug can't be changed at all after publication.